**I filter on `type: "system"` to catch the informational messages in the TypeScript Agent SDK, but I never see the tool usage summary. Which subtype is it?**

It has no subtype, and it isn't a `"system"` message. `SDKToolUseSummaryMessage` uses its own top-level type, `"tool_use_summary"`, so a system-only filter passes over it. The message summarizes tool usage in a conversation:

```typescript
type SDKToolUseSummaryMessage = {
  type: "tool_use_summary";
  summary: string;
  preceding_tool_use_ids: string[];
  uuid: UUID;
  session_id: string;
};
```

Check `message.type === "tool_use_summary"`, then read the text from `summary` and the array of ID strings from `preceding_tool_use_ids`. None of its fields are optional.